**A session with no summary in a team usage report**

Priya, an Owner of a Claude Enterprise organization, opens her marketing team's smart report, an analysis of how the team uses Claude. She clicks a workstream (a group of similar work) and expects a one-paragraph summary for every session. Some summaries aren't there, and she wonders whether the report broke.

One reason a summary can be absent is a privacy guardrail. When Claude identifies a session as involving a restricted topic, such as union activity, health or political views, that session is used only for aggregate analysis and the report shows no session summary for it. Personal conversations go further: individual sessions and names are left out too. Priya can't switch this behavior off, since the guardrail is always on. The aggregate analysis is where such sessions are used.